# Leaving standalone Claude Design: what to move, save, or leave alone

Claude Design started at its own URL, claude.ai/design. Since September 16 it has also worked inside every Claude conversation, where it can draw on the user's context, files, and connectors. On October 8, 2026, Anthropic announced that it is folding the standalone site into Claude, explaining that running two versions slows down fixes for both. The site remains at claude.ai/design until December 14, which gives users time to move over. The right action depends on what a user has there.

**If the organization has design systems, migrate them.** Open the Artifacts page in Claude and click "Migrate team design systems." One migration covers every design system in the organization. It does not alter the originals, which stay unchanged in the standalone version until it closes.

**If the concern is projects, no action was required at the time of the announcement.** Anthropic's wording was "Your projects need nothing from you yet." They keep working in the standalone version until it closes.

**If chats or comments matter, save them.** Chats with Claude and comments on projects stay in the standalone version. They won't be available after it closes.

**If public links are in circulation, expect them to break.** Public links to standalone projects stop working when the site closes.

Anthropic also publishes a migration guide with more information.